**How do I hit the Claude API from curl using the login I already have in `ant`?**

Have the Anthropic CLI print the bare access token and substitute it into the `Authorization` header. `ant auth print-credentials --access-token` outputs just the token, which suits curl or any other raw-HTTP script:

```sh
curl https://api.anthropic.com/v1/messages \
  -H "Authorization: Bearer $(ant auth print-credentials --access-token)" \
  -H "anthropic-version: 2026-10-21" \
  -H "content-type: application/json" \
  -d '{"model": "claude-opus-5-6", "max_tokens": 1024, "messages": [{"role": "user", "content": "Hello"}]}'
```

This sends one user message to `claude-opus-5-6` through `/v1/messages`, with output capped at 1024 tokens. The three headers carry the OAuth token as a bearer credential, the API version `2026-10-21`, and the JSON content type. The shell runs the `$(...)` part first, so the token comes from your `ant` profile each time you issue the command.